While testing a travel itinerary planner, a developer watches a spending limit take effect unevenly. The thread looking up hotels has stopped, yet the thread comparing train routes is still finishing a response. She suspects the limit failed on the second thread.

This is expected behavior for session budgets in Claude Managed Agents (beta). A session budget is a hard ceiling on the session's list cost, meaning its consumption priced at public list rates. In a multiagent session, every thread shares that one budget, but each thread pauses independently as the cap is reached. The hotel thread can therefore sit at `budget_reached` while the train thread completes the model request it already had in flight.

The platform stops issuing new model requests at the cap and lets in-flight ones complete, so her final `usage.list_cost` can land a fraction past `max_list_cost`.